**Resumable Messages in batches: stops with no token**

Resumable Messages (beta header `resumption-2026-10-08`) lets a paused Claude turn continue with a resumption token, but enabling it on a Message Batch request doesn't guarantee a token. A request can stop early and return none. Refusals are a fixed case: a refusal in a batch has no resumption token at all. Code that processes batch results should confirm that `stop_details` contains `resumption` with `type` set to `available` before it builds a resuming request.